# How to restrict MCP servers from a managed settings file in Claude Code

These steps apply when a machine's `managed-settings.json` ranks below another managed source, such as server-managed settings from claude.ai. Several MCP keys take effect from any admin source (remote settings, an MDM policy or a managed settings file), so the file can still tighten policy.

**1. Add the restrictive keys.**

```json
{
  "allowManagedMcpServersOnly": true,
  "disableClaudeAiConnectors": true,
  "disableDirectMcpSkills": true
}
```

**2. Supply an allowlist.** The `true` for `allowManagedMcpServersOnly` turns on the MCP allowlist lock, but nothing is blocked until a managed source or parent settings provide an `allowedMcpServers` list. Parent settings are those passed by a host application that launches Claude Code. With the lock on, the managed list comes from the highest-ranked admin source that sets one. This behavior requires v2.1.273 or later.

**3. Deny specific servers where needed.** An entry in `deniedMcpServers` applies from any admin source, and so does the `true` for `disableClaudeAiConnectors`. Both need v2.1.273 or later.

**4. Decide on skills from MCP servers.** The third key above turns off skills from MCP servers other than claude.ai connectors, whichever admin source holds it. To turn those skills on instead, set `disableDirectMcpSkills` to `false` in the highest-ranked admin source you use. A `false` in the HKCU registry is ignored. Skills from MCP servers require v2.1.331 or later.

**5. Verify.** Run `/status` or `claude doctor`. If an admin source sets `allowManagedMcpServersOnly` or an `allowedMcpServers` list and its value isn't the one in force, both commands name that source and key.